A leftover background job can remain on the computer after a trial forecast session in Claude Science ends early. To locate it, run:

```
ps axww | grep "bg.py _run"
```

Then stop it, substituting its process ID for PID:

```
kill -- -PID
```

That second command ends the simulation launched by the job as well. Cleanup by hand is for interrupted sessions, since the clinical-trial-forecast skill's workflow (anthropics/life-sciences on GitHub) shuts down its simulation jobs itself on finishing.